When the target language of a migration has a cheap typecheck, Anthropic's Claude Code Migration Kit folds the compile step (Step 4) into the translation step (Step 3). Making that happen means removing certain denies from `settings.json`, and only the human does so, at the gate. Claude's role is to ask for the change, not to make it. The `code-migration` skill calls this pre-translation check the "referee price" and the settings change the "dissolve edit".